**Results of a personal-connector task in a Slack channel**

Personal connectors, the tools on a member's own claude.ai account, can be used only for that member's requests, but the results aren't private once posted. In Claude Tag (Claude in Slack), whatever Claude posts back to a channel thread is readable by everyone there, like any other work Claude does in a channel. A member who wants to see every result before it posts can choose **Allow with review** when Claude asks to use their connectors.